**Do I have to opt in on every Messages API call to use our Priority Tier commitment? Our code never sets anything tier-related.**

No opt-in is needed. The Claude Messages API has a `service_tier` parameter that controls which tiers a request may use, and its default is `"auto"`. The two accepted values:

- `"auto"` uses Priority Tier capacity when it is available and falls back to your other capacity when it isn't.
- `"standard_only"` uses standard tier capacity only.

Your calls already behave as `"auto"`. The per-request choice you make is really an opt-out: send `"standard_only"` when you don't want a call to use Priority Tier capacity. Priority Tier requires an existing commitment, which is no longer sold, and service tiers are legacy.